A retry can write the prompt to a model's cache and yet report those tokens as cache reads. That happens when a refused Claude request is resent to another model with a discount: each token removed from `cache_creation_input_tokens` is added to `cache_read_input_tokens` in the retry's `usage`. The write still takes place, so the following turn on the same model finds the cache readable. The accounting shift comes from fallback credit, a Claude Platform beta that alters the bill alone.